**We validate everything with Valibot. Can Claude's structured outputs in the Anthropic TypeScript SDK use that, or am I stuck with Zod?**

Valibot works, and so do ArkType and other libraries that implement Standard Schema, a shared interface for validation libraries. This support is currently in beta, which affects both the import and the method you call. The helper is `betaStandardSchemaOutputFormat`, imported from the beta path:

```ts
import { betaStandardSchemaOutputFormat } from '@anthropic-ai/sdk/helpers/beta/standard-schema';
```

Send the request through `client.beta.messages.parse()`. The non-beta `client.messages.parse()` is what the SDK pairs with the Zod helper and the raw JSON Schema helper, so if you are porting Zod code, remember to add `.beta` to the call.